**Session budget changes and paused workflow runs**

The session budget in Claude Managed Agents (beta) pauses every open workflow run when it is reached. A workflow run is one execution of a multi-agent program written by the session's agent. Raising the budget or removing it resumes the runs that it paused, with two exceptions. Runs that an interrupt also paused don't resume from the budget change. And when the session's usage includes a model with no list price, raising the budget isn't enough: only removing it resumes the runs.